A screening technician's liquid handler writes one row when it draws liquid up and another when it releases it, and he plans to label each row accordingly in Allotrope Simple Model (ASM) output. The Field Classification Guide in the instrument-data-to-allotrope skill (bio-research plugin, anthropics/knowledge-work-plugins) says not to use a "transfer type" field. For liquid handlers, one measurement represents a complete transfer, meaning aspirate plus dispense. He matches the two operations by probe number, creates one measurement per pair, and uses source fields for the aspirate location and destination fields for the dispense location.

```json
{
  "measurement identifier": "TRANSFER_001",
  "sample document": {
    "source well location identifier": "1",
    "destination well location identifier": "2",
    "source well plate identifier": "96WP001",
    "destination well plate identifier": "96WP002"
  },
  "aspiration volume": {"value": 26, "unit": "μL"},
  "transfer volume": {"value": 26, "unit": "μL"}
}
```